Adopting a new Claude API version from Python is a dependency change. Requests sent through the Anthropic Python SDK follow the API version that was current at the release of the SDK's major version, so a minor upgrade inside the same major version leaves you on the API version you already had. The way forward is to install a new major version of the `anthropic` package.